An accountant reviewing expense claims wants more than an average: she wants to see the typical claim, the extremes and any amounts below zero. For numeric columns, which it calls metrics, the `/explore-data` skill in the data plugin of anthropics/knowledge-work-plugins lists these checks:

```
min, max, mean, median (p50)
standard deviation
percentiles: p1, p5, p25, p75, p95, p99
zero count
negative count (if unexpected)
```

A percentile such as p95 is the value that 95 percent of rows fall at or below, so p50 is the median. Comparing the median with the mean shows her whether a few large claims pull the average up, and p99 shows the top end. The negative count is reported only when negatives are unexpected, which fits a claims column where amounts should be positive.